**Q: My agent sometimes needs a different set of tools partway through a conversation. Has Anthropic shipped anything for the Claude API that lets me swap them without throwing away the prompt cache?**

Yes, as a beta. Anthropic's Claude changelog announced it on July 24, 2026, under the title "Add or remove tools mid-conversation and keep your cache." The entry is listed for API accounts. With the beta, a developer can change the list of tools for a conversation from one turn to the next, adding some or removing others, and the prompt cache is not lost when that happens.